`federation_rule_id`, `service_account_id`, `organization_id` and `workspace_id` are the ID arguments of `WorkloadIdentityCredentials` in the Anthropic Python SDK. Every Workload Identity Federation token exchange for the Claude API carries the first three. The workspace ID is added when the federation rule covers more than one workspace.

```python
from anthropic import WorkloadIdentityCredentials, IdentityTokenFile

credentials = WorkloadIdentityCredentials(
    identity_token_provider=IdentityTokenFile("/var/run/secrets/anthropic.com/token"),
    federation_rule_id="fdrl_...",
    organization_id="00000000-0000-0000-0000-000000000000",
    service_account_id="svac_...",
    workspace_id="wrkspc_...",
)
```